**Anyone have a minimal TypeScript snippet for knowing when to stop reading a Claude Managed Agents stream?**

This is the idle-break gate. Here `stream` comes from `client.beta.sessions.events.stream(session.id)` in the SDK's beta namespace, and `handle` is your own event handler.

```ts
for await (const event of stream) {
  handle(event)
  if (event.type === 'session.status_terminated') break
  if (event.type === 'session.status_idle') {
    if (event.stop_reason.type === 'requires_action') continue
    break
  }
}
```

Every event reaches `handle` before the exit checks run. The `continue` keeps the loop alive while the agent waits on your client, for instance for a tool confirmation. The last `break` catches `end_turn`, `retries_exhausted` and `budget_reached`. On a self-hosted sandbox, add a check: a `requires_action` idle with no pending tool call signals a worker failure, so don't `continue` on it forever.